Where the work happens determines which Google integration to choose. A user chatting at claude.ai who wants Claude to look up an email, a calendar entry, or a Drive file needs the Google Workspace connectors, which let Claude search and reference Gmail, Calendar, and Drive. A user already inside a document, spreadsheet, or slide deck who wants Claude to come to that file and edit it needs the sidebar extension, Claude for Google Workspace, which is in beta.